A genealogy app has Claude trace a family line by pulling census and parish records, one tool call after another. Deep searches outgrow the context window, so the developer wrote a token counter and a do-it-yourself summarizer.

Compaction at a token threshold, supported by the SDK's tool runner (beta), replaces that code. When the conversation reaches a threshold that you can set, the Claude API summarizes it. The runner sends the summary back automatically on its later requests, which lets the search continue beyond the context window.

Setup has two parts. First, put an entry of type `compact_20260112` in the `edits` array of the runner's `context_management` request parameter:

```json
{"edits": [{"type": "compact_20260112"}]}
```

Second, create the runner with the `compact-2026-01-12` beta. The runner doesn't add it for you.

While that entry is present, the runner can't compact on demand, so pick one kind per runner.